Since the sandbox configuration needs editing anyway, an engineer on a real-estate listing agent figures it's a good moment to tidy the outbound network settings. The agent runs on self-hosted Claude Managed Agents on GKE, where the cluster dropped Agent Sandbox `v1alpha1` early and the sandbox chart must be reinstalled.

The tidy-up doesn't belong in this change. Preparing the sandbox values file (`cma-values.yaml`) for a reinstall involves one removal and one check. The engineer removes `gke.sandboxAPIVersion` if it was set, then confirms that any `image.tag` or `image.references` matches the release that the server runs.

Every other `egress` or `gke` value stays exactly as it is. A reinstall keeps the existing network policies and doesn't remove old ones, so changing those values now would leave the old policies in the cluster.